# A state machine for the `wait` call in Claude's async tools

On the Claude Messages API, Claude calls the wait tool (`wait_20261101`) when it has nothing else to do or say until a running tool call reports back. The application's handling fits three states.

**Received.** A response contains a `wait` call. Two guards control the next step: at least one tool call must be running, and the response must call no other tool (a server tool call or an MCP connector call with no result counts as one). With both true, move to Held. With either false, go straight to Answering.

**Held.** Holding means leaving the call unanswered for a while. The response that carried it has already returned, so nothing stays open. The first of three events ends this state:

| Event | Detail |
| --- | --- |
| Result ready | A running call has a result to send |
| User message | The user writes something new |
| Time limit | The smaller of the call's `timeout_seconds` and the tool's `max_wait_seconds` passes |

When neither value is set, the third event never fires, so consider a limit of your own.

**Answering.** Build the next `user` message. The `wait` call gets an ordinary `tool_result` block, which can't be a running result. Late results go in the same message. On the user-message transition, the user's text comes last, after those late results, and if a call stays running, Anthropic recommends ending the answer's `content` with a space and then this text:

```text
If a message from the user follows that you have not answered and it needs a tool call, make that call now. Otherwise write your reply in a response with no call, even if you can only say that the work is still running. Do not call wait in that response.
```